A code-review service connects its agent to GitHub's tool server, and that server needs a login. The developer looks through the agent definition for a token field and considers appending the token to the URL.

Claude Managed Agents keeps authentication elsewhere. The agent's declaration of an MCP server, an external tool provider, carries a name and URL but no auth. Credentials for the server's URL are stored in a vault, and a session, one run of the agent, attaches one or more vaults. In the Java SDK (`beta()` namespace) that is `addVaultId` on `SessionCreateParams.builder()`:

```java
var session = client.beta().sessions().create(SessionCreateParams.builder()
    .agent(agent.id())
    .environmentId(environment.id())
    .asyncTools(BetaManagedAgentsSessionAsyncToolsEnabledParams.builder().build())
    .addVaultId(vault.id())
    .build());
```

The `vault` object comes from `client.beta().vaults().create(...)`, and credentials are added to it with `client.beta().vaults().credentials().create(vault.id(), ...)`.